**What does the token request to my authorization server look like?**

*Our token URL redirects to a regional server and expects JSON. It's sometimes slow, too. Any trouble with Claude Tag?*

All three can be trouble. In Claude Tag federated agent access, the token exchange with your authorization server is a form-encoded `POST`, so your endpoint has to accept form encoding rather than only JSON. The exchange doesn't follow redirects, so register the address that answers the request directly. It also has to complete within about 10 seconds. This is current behavior and may change. Check that your token endpoint handles form-encoded requests, responds without redirecting, and answers inside that time.